**One error name, several causes**

"It says `invalid_grant` again" is all that the bug tracker of a landscaping-estimate app records when trading a customer's approval for tokens fails. The developer wants a checklist.

The token endpoint of Claude Platform OAuth, which is in beta, returns `invalid_grant` at the code exchange in these cases:

1. The authorization code expired. It lasts 5 minutes.
2. The code was already used. It works once.
3. The person who approved has signed out.
4. The code doesn't match the `redirect_uri` or the PKCE `code_verifier`. A mismatch also uses up the code.
5. The customer approved again with the same scopes while their connection has a refresh token.

A refresh (`grant_type` set to `refresh_token`) can return `invalid_grant` too, so the tracker should record the grant type along with the `error_description` from the JSON body.